Two fields share the name `type` in an event from the Compliance API Activity Feed, and they answer different questions. The top-level one says what happened, for example `claude_chat_created`. The nested one, for example `user_actor`, says what kind of party acted, and it sits beside `email_address`, `user_id`, `ip_address`, and `user_agent` inside the `actor` object. An example chat-creation event also includes `id`, `created_at`, `organization_id`, `organization_uuid`, `claude_chat_id`, and `claude_project_id`. Each such event is called an `Activity` record.